**Does the directory matter when resuming a Claude Code session by ID?**

That depends on the version. On Claude Code releases before v2.1.223, the lookup went no further than the current project directory and its git worktrees, so you have to return to the directory where the session last worked before resuming it. From v2.1.223, the current project is checked first and all other projects on the machine come next. Both behaviors describe the same command, `claude --resume <session-id>`.